Forced tool use, meaning `tool_choice` of type `any` or `tool`, is not supported on Claude Opus 5.6. Either type returns a 400 error, including on the token counting endpoint:

```text
tool_choice: type "tool" and "any" are not supported for this model.
```

This is a breaking change for code migrating from Claude Opus 5, 4.8, 4.7, 4.6, 4.5, 4.1 or Claude Sonnet 5.